A one-letter reply such as `C`, with `stop_reason` set to `max_tokens`, is the intended result of the `ant` CLI command below. The last message stops right before the letter, so Claude Opus 4.5 writes the letter first, and the one-token limit then ends the response. That last `assistant` message is a prefill. Raise `--max-tokens` for longer answers. Claude Opus 4.5 is deprecated on Anthropic-operated platforms.

```bash
ant messages create \
  --model claude-opus-4-5-20251101 \
  --max-tokens 1 \
  --message '{role: user, content: "What is Latin for ant? (A) Apoidea, (B) Rhopalocera, (C) Formicidae"}' \
  --message '{role: assistant, content: "The answer is ("}'
```